Who owns an asset of record, which firm handles it, and what ID it carries in the IP management system are all captured per asset in the IP Counsel plugin's register, through `owner`, `outside_counsel` and `docket_id`. Alongside them sit `business_owner`, jurisdiction, mark or title, application and registration numbers, key dates and notes. Five kinds of asset are allowed in `type`: trademark, patent, copyright, design and domain. For `status`, the trademark entry offers pending, registered, lapsed, abandoned and cancelled. This layout is the register template of the `/ip-legal:portfolio` skill in Anthropic's claude-for-legal repository.